**What a `refusal` stop reason asks of a message thread**

A `stop_reason` of `"refusal"` means you should stop sending continue requests on that message thread. Message threads are a Claude API beta (header `message-threads-2026-08-12`) that stores the conversation on the server. The API might have stored the refused turn already, and a continue request has no way to delete it. Open a fresh thread and either omit the turn that triggered the refusal or reword it:

```json
"thread": {"type": "create"}
```

Anthropic's SDK thread helper handles this case itself: it discards the refused turn and begins a new thread on its next turn.